Trusting a private certificate authority in self-hosted Claude Managed Agents on Docker Compose takes one of two paths. Where `.env` already sets `SSL_CERT_FILE`, add the certificate to that file. Otherwise:

1. Save `ca.pem` next to `docker-compose.yml` and run `chmod go+r ca.pem`.
2. Uncomment the mount to `/etc/cma-server/ca.pem`, repeating it under `cma-server`'s own `volumes:` list if present.
3. Write `SSL_CERT_FILE=/etc/cma-server/ca.pem` in `.env`.
4. Run `docker compose up -d --force-recreate cma-server` with the `COMPOSE_FILE` value or `-f` options that started the stack, from a terminal free of `ANTHROPIC_`, `CMA_`, `SSL_CERT_`, and proxy variables.